Mei writes Python helpers for a greenhouse-monitoring agent. One returns lines of a log, another a dict of sensor readings, a third a bare number. She wants one place that prepares any of them for sending back to Claude.

The Claude Cookbook's tutorial on programmatic tool calling (PTC), published November 24, 2025, has such a step. PTC is the Claude API feature that lets Claude's code call tools from the code execution environment, using the beta messages API with `advanced-tool-use-2025-11-20`. The client runs each tool and turns its return value into a string for the `content` of the `tool_result` block:

```python
if isinstance(result, list) and result and isinstance(result[0], str):
    content = "\n".join(result)
elif isinstance(result, (dict, list)):
    content = json.dumps(result)
else:
    content = str(result)
```

Mei's log lines are joined with newlines, because they form a non-empty list whose first item is a string. Her dict, like any other dict or list, is serialized as JSON. The number goes through `str`.